**Q: I started a multiagent session in Claude Managed Agents using `agent_with_overrides`, expecting the whole team to pick up my changes. The reviewer subagent didn't. Why?**

Overrides have a narrower reach than that. In this beta feature, `agent_with_overrides` overrides agent configuration for a session, and in a multiagent session it applies to the coordinator (the agent that delegates) and to its `self` copies, the ones spawned from a `{"type": "self"}` roster entry.

Your reviewer is referenced by ID, and roster agents referenced by ID always run with their own as-created configuration. The overrides do not propagate to them. Any setting that the reviewer needs therefore belongs in the reviewer's own agent configuration.